**Conservative action with `<do_not_act_before_instructions>`**

The sample prompt for conservative action, wrapped in `<do_not_act_before_instructions>` tags, steers current Claude models (including Claude 4.6 and later and Claude Haiku 4.5) toward hesitancy. Claude is told to leave files alone without a clear instruction and to treat ambiguity as a cue for information, research and recommendations.

```text
<do_not_act_before_instructions>
Do not jump into implementation or change files unless clearly instructed to make
changes. When the user's intent is ambiguous, default to providing information, doing
research, and providing recommendations rather than taking action. Only proceed with
edits, modifications, or implementations when the user explicitly requests them.
</do_not_act_before_instructions>
```